**Message threads have one status for all supported models**

Message threads, which keep a Claude conversation on the server so that each later Messages API request carries only new messages, do not vary in maturity by model. The feature is in beta on every model that supports it. `claude-fable-5-2`, `claude-opus-5-6`, `claude-sonnet-4-6` and `claude-haiku-4-5-20251001` are all supported, and all have the same beta status, with the required header `message-threads-2026-08-12`.